A `/7` block of IPv4 addresses is too wide to allow, and so is an IPv6 `/31`. Those blocks exceed the breadth limits of IP allowlisting, the beta feature that lets Claude Platform and Claude Enterprise organizations accept covered requests only from listed IP ranges. The broadest CIDR range permitted is `/8` in IPv4 and `/32` in IPv6. Single addresses and ranges share one list per organization, and that list holds up to 1,000 entries.